How cheap is input served from the prompt cache? The answer depends on the Claude model. The steepest reduction, to 2.5% of the base input price, applies to Claude Mythos 5.1, Claude Mythos 5.2, Claude Fable 5.1 and Claude Fable 5.2. A rate of 5% applies to Claude Sonnet 5.5, Claude Sonnet 5.6, Claude Opus 5.5 and Claude Opus 5.6. At 10%, which comes to $0.50 per million tokens, sits the cache read rate of Claude Opus 4.8.